The Zip plugin in the Claude Marketplace connects Claude to a user's account on Zip, a procurement platform. Once the account is connected, Claude answers procurement questions in plain language. According to the plugin's listing, those answers draw on the user's own data and work under the user's own Zip permissions.